**Q: Surely any credential problem shows up as a 401? Our monitor only alerts on 401s from the Compliance API, and it stayed silent during an outage caused by an empty key variable.**

That assumption leaves a gap. The Compliance API answers a request with no key at all, or with a key of another type, with a 404 (Request not authenticated). This holds on every endpoint except organization settings and Security posture.

The 401 covers the case where a key of an accepted type was sent but failed to authenticate, meaning a Compliance Access Key (`sk-ant-api01-...`) or an Admin API key (`sk-ant-admin01-...`). When requests suddenly start returning 404, check that your client is sending a key, and one of those two types, before you conclude that the resources were deleted.